Priya builds a Linux service that joins Zoom video sessions and processes their media. Her teammates want to type a short instruction to the bot during a session and see it report back on what it is doing, and she wonders which feature should carry those messages.

The Chat (Linux) example in the Video SDK skill of the Zoom plugin for Claude points to chat. This partner-built plugin, found in the anthropics/knowledge-work-plugins GitHub repository, helps plan, build and debug Zoom integrations. Its example recommends chat for three needs: bot commands, status updates, and a control channel for media pipelines.

Priya's case fits the example's stated condition, which is that chat acts as a lightweight control or status channel around a media workflow. Her teammates' instructions would travel through chat as bot commands, and the bot's progress reports would return through chat as status updates.